An equity research associate covers a company that has just reported its quarter. She has the call and the new filings, a spreadsheet model whose numbers are now out of date, and a note still to write for the senior analyst. She wants one agent that handles those steps in order.

Anthropic's Earnings Reviewer (`earnings-reviewer`), a managed-agent template in the `anthropics/financial-services` GitHub repository, is built for that sequence. It starts from the earnings call and filings, updates the financial model, and then drafts a note. The repository lists it under the equity-research vertical plugin. A deployed copy is started with a steering event, the instruction that names the company and reporting period:

```
Process earnings: <ticker> <period>
```

The written result is a note draft, produced after the model update.